**Recipe: turning Claude Tag source objects into readable labels in Python**

A report on Slack channels is easier to read when each source object from the Claude Tag API (beta, Claude Enterprise organizations only) becomes a short label. A source names the level that a setting's value comes from. These functions work on parsed JSON:

```python
def label(source):
    if source is None:
        return "not stored here"
    kind = source["type"]
    if kind in ("slack_channel", "slack_parent_channel"):
        return f"{kind} {source['slack_channel_id']}"
    if kind == "slack_workspace":
        return f"workspace {source['slack_workspace_id']}"
    if kind == "slack_grid_channel":
        ids = source["slack"]
        return f"grid {ids['workspace_id']}/{ids['channel_id']}"
    return kind

def label_instructions(source_list):
    return [label(s) for s in source_list]
```

**ID fields need no null check.** Four types carry an ID, and it is never `null`. The channel and a code channel's parent share `slack_channel_id`. The workspace, or settings stored on its Grid, uses `slack_workspace_id`. The same channel under another Grid workspace uses `slack`, which holds Slack's own IDs.

**Instructions need their own function.** Their source is a list of every level that contributes text, broadest first, and it is empty when none does. A read of stored values can list only the channel or workspace itself. The list can't be used to split the joined text, because it doesn't show where a level's text ends. Read each level's stored values for that, and look in claude.ai for the Slack defaults.

**The input should come from an inherited read.** Add `include_inherited=true` to any `GET` request that returns channels or workspaces (`includeInherited` in Java and PHP, `IncludeInherited` in C# and Go). The response then holds the values that apply, and `enabled` and `guest_policy` are never `null`. A `503` means that the API couldn't read a level, so resend the request.